A note-taking assistant checks Claude's tool arguments before saving a note. When a required field is missing, the current code raises an exception and the whole conversation ends. The developer would prefer to tell Claude what arrived and carry on.

In a manual tool loop with the Anthropic Python SDK and eager input streaming (`"eager_input_streaming": True`, under which the server does not validate tool input), an input that parsed but fails validation still has a `block.id`. The loop skips the tool and answers with an error result:

```python
import json

tool_results = []
for block in [b for b in response.content if b.type == "tool_use"]:
    args = block.input
    if not (isinstance(args, dict) and isinstance(args.get("path"), str)
            and isinstance(args.get("contents"), str)):
        tool_results.append({"type": "tool_result", "tool_use_id": block.id, "is_error": True,
                             "content": json.dumps({"INVALID_JSON": json.dumps(args)})})
        continue
    # run the tool and append its result
```

The `content` wraps the rejected arguments under the key `INVALID_JSON`. It goes back to the Claude API in the next user turn with the other results.